Owen has inherited an "Image to CAD" app that turns a photo of a metal part into a STEP file, an industry standard format for 3D models. The code calls Claude several times in a loop, and he can't tell which part makes the model and which part checks it.

The app follows the evaluator-optimizer workflow pattern, in which a Producer takes input and creates output while a Grader evaluates the output against criteria. In this app, the Producer is Claude using the CadQuery library to model and render the part. The grading step is the call that asks Claude to compare the rendering against the original image. The loop Owen sees is the feedback path: when the grading finds issues, feedback returns to the Producer, and the cycle repeats until the rendering is accepted.